"What would it even pick up from my emails?" asks a physical therapist who wants referral outreach written the way he talks. The outreach-composer skill in Anthropic's Small Business plugin answers with a concrete list. From the owner's writing samples, Claude extracts specific, imitable traits into a voice profile, a description of how that owner writes.

The traits are sentence length, greeting and sign-off habits, contractions, whether the owner uses exclamation marks, how direct the ask is, what the owner calls their own product, regionalisms, and the things the owner never does.

The skill then tells Claude to save the profile so that every later run inherits it. When the therapist returns with another list of contacts, Claude reads the saved profile instead of rebuilding it.